**Q: Got a curl template for updating a service account on the Claude API? Also, does my Admin API key go in the auth header?**

Here is the pattern for the Update Service Account endpoint:

```bash
curl https://api.anthropic.com/v1/organizations/service_accounts/$SERVICE_ACCOUNT_ID \
    -H 'Content-Type: application/json' \
    -H 'anthropic-version: 2026-10-21' \
    -H "Authorization: Bearer $ANTHROPIC_API_KEY" \
    -d '{}'
```

Despite the variable name `$ANTHROPIC_API_KEY`, the Bearer credential must be an OAuth access token with the `org:admin` scope, and Admin API keys are not accepted. Get the token from `ant auth login --scope org:admin` or a workload identity federation rule. Set `$SERVICE_ACCOUNT_ID` to the ID of the account to update. The `anthropic-version` header is optional. To make a change, replace the empty `{}` body with `description`, `organization_role` or both.